List Effective Spend Limits is an endpoint of the Claude API, documented among the beta organization endpoints of the API reference. It is called with the HTTP method GET at the following path:

```
GET /v1/organizations/spend_limits/effective
```

For each member of an organization, the endpoint lists two things. One is the effective spend limit for that member, and the other is the member's period-to-date spend, meaning the amount spent so far in the period.